A wedding stationery shop offers a button that fixes spelling on a customer's invitation text. The developer wants typos corrected quickly and cheaply, with no rewritten verses or suggestions about the font.

Lower settings of the effort parameter fit this on Claude Opus 4.8. Effort trades capability for speed and lower cost, and Claude Opus 4.8 respects effort levels strictly, especially at the low end. At `low` and `medium`, it scopes its work to what was asked and does not go beyond the request, which is good for latency and cost. A spelling fix is a short, scoped task, the kind that `low` is reserved for.

One caution applies if the button grows into something harder, such as working out a seating plan: moderately complex tasks at `low` effort carry some risk of under-thinking on Claude Opus 4.8.